**A missing `undo_edit` and a specific tool name**

An agent that edits text through a Claude API tool should expect two things after leaving Claude Haiku 3 or Claude Haiku 3.5 for Claude Haiku 5.5. No `undo_edit` command is available, and the tool goes by the name `str_replace_based_edit_tool`. Both follow from the text editor tool version that the migration calls for:

```text
text_editor_20250728
```